**Q: Since the Anthropic C# SDK has `src/Directory.Build.props`, every project shares identical compiler settings, doesn't it?**

Not entirely. Two things hold throughout `src/` in anthropics/anthropic-sdk-csharp: warnings are errors, and nullable reference types are on. Other settings, namely target frameworks, `LangVersion` and `ImplicitUsings`, come from `src/Directory.Build.props`, but several projects override them. `ImplicitUsings`, for instance, is off in the `Anthropic` project but on in most platform packages and in the examples. The repository's CLAUDE.md therefore tells contributors to follow the project they are working in rather than assuming its settings match another one.